**Status `! Connected · tools fetch failed`**

`! Connected · tools fetch failed` is a status that Claude Code's `claude mcp list` command can show next to a Model Context Protocol (MCP) server. It says the connection was made, but the server couldn't list its tools. The error detail is available through `claude mcp get <name>`, where `<name>` is the name you registered the server under. For a server named `claude-code-docs`:

```bash
claude mcp get claude-code-docs
```